The Porkbun MCP server includes tools that make changes as well as tools that read. Its Claude marketplace listing shows `register_domain`, `renew_domain`, `transfer_domain`, `update_auto_renew`, `update_nameservers` and `update_contacts`. An AI assistant uses them to act on domains through the Porkbun v3 API, which the official server exposes as native tools.